**Q: Can I detect which of my customers' user profiles aren't approved for EFS yet by logging who gets `storage_not_approved`? Seems like a cheap check.**

No, that log could miss some. In a Claude Platform workspace with Enterprise Frontier Safeguards (EFS) on, Anthropic might not refuse every request from an unapproved user profile. A request that goes through therefore doesn't show that the profile is approved. The same holds for the related 400 codes `human_review_exemption_not_approved` and `access_transparency_not_approved`.

Requests that aren't refused are still subject to EFS, and their safety data is held in the workspace's bucket. Treat the approval errors as something to troubleshoot when they occur, and don't use them to find unapproved profiles.